**Q: I'd rather write plugin eval cases by hand. Can `claude plugin eval init` skip the interview?**

Yes. In Claude Code v2.1.269 or later, `--bare` skips the authoring interview with Claude and writes a blank `prompt.md` and `graders/criteria.md` for the case you name:

```bash
claude plugin eval init first-case --bare
```

Running without a terminal also produces a blank single-case template. In both situations the `name` argument, which is the case name, becomes required, because the template is written for that case.

The opposite flag is `-i, --interactive`. It requires the interview, and when no terminal is available the command fails instead of falling back to a template.